**Getting a refresh token after a customer has linked**

A customer's access token in Linked billing (Claude Platform OAuth, beta) expires within 1 hour, and renewing it without the customer takes a refresh token. When a customer linked without granting one, the back end needs a repeat approval that requests `billing:attribution offline_access`. The code exchange after that approval returns a new connection ID, which must overwrite the stored one. Before the app can request those scopes, an Admin has to open its **Permissions** tab in the Claude Console and switch on **Offline access**.